**Porting notes: rate limit behavior when a Claude API client moves from Java to Go**

Two request parameters change spelling in the move, and neither one affects how much rate limit capacity the service has.

| API name | Java and PHP | C# and Go |
| --- | --- | --- |
| `max_tokens` | `maxTokens` | `MaxTokens` |
| `inference_geo` | `inferenceGeo` | `InferenceGeo` |

**Drop the low output ceiling.** The Java client kept `maxTokens` small to save output tokens per minute (OTPM). That saved nothing. OTPM is applied in real time to the tokens that the model generates, so the Go client can set `MaxTokens` higher with no rate limit downside.

**Merge the two throttles.** The old code ran one throttle for `"us"` traffic and another for `"global"` traffic, each assuming a full allowance. Rate limits are shared across all values of the parameter, so both kinds of request consume one pool. The Go client needs a single throttle regardless of `InferenceGeo`.

**Treat input accounting as provisional at send time.** For input tokens per minute (ITPM), the API makes an estimate when a request begins and corrects it during the request to reflect the input tokens actually used.

**Keep the 429 text in the logs.** The Messages API limits requests per minute (RPM), ITPM and OTPM for each model class, and its 429 error describes which limit was exceeded. A 429 can also follow a sharp increase in usage, through a ramp limit on how fast token usage grows, which matters if the new client raises traffic suddenly. When a `retry-after` header is present, sleep for that many seconds before retrying. A 429 for reaching the usage tier's monthly spend cap has no such header, and retries fail until access resumes.